A novelist's editor has returned a chapter full of marked-up suggestions, and the novelist wants the words and the suggestions pulled out as simple text, with no need to touch the formatting.

When only the text of a `.docx` file needs to be read, the docx skill in Anthropic's claude-agent-sdk-demos repository has Claude convert the document to markdown with pandoc. The skill chooses pandoc because it preserves document structure well and can show tracked changes. The command is:

```bash
pandoc --track-changes=all path-to-file.docx -o output.md
```

The `--track-changes` option takes one of three values: `accept`, `reject` or `all`. The skill's example, labelled as converting to markdown with tracked changes, uses `all`, and the result is written to `output.md`, where the chapter and the editor's changes can be read together.